Some big tasks in Claude Code finish faster than you would expect, because parts of the work run in parallel while the main conversation stays uncluttered. This happens on large jobs, for instance a refactor across many files or a wide search of the codebase, and Claude frequently arranges it unprompted. The specialized workers behind it are called subagents, and custom ones can be defined for repeat workflows.